**`GOOGLE_CLOUD_PROJECT` as the second-choice project variable**

`GOOGLE_CLOUD_PROJECT` is the fallback variable for the Google Cloud project ID in the beta SDK clients for Claude Models on Google Cloud (Anthropic managed), the Anthropic-operated Claude API reached through a Google Cloud project. A client reads it only when `ANTHROPIC_GOOGLE_CLOUD_PROJECT` is unset, because that variable is checked first. If both are missing, the client turns to Application Default Credentials (Google's mechanism for supplying credentials) and uses the project reported there. That last step works only when the credential type carries a project.